A game studio's tools engineer, Tomás, runs a Claude Agent SDK app on Claude Opus 5 with the `claude_code` system prompt preset. He defined a helper agent for checking level scripts, yet Claude tends to do the checking itself, and he wonders whether delegation has been switched off.

Delegation is still possible. When a query uses the `claude_code` preset and the model is Opus 5, Claude Code adds a line to its system prompt telling Claude not to call the Agent tool unless it's asked to. The Agent tool is how Claude invokes subagents, the separate agent instances that take on focused subtasks, and it stays available under the preset.

Tomás can therefore ask for the subagent by name in his prompt, such as "Use the script-checker agent to review the boss level." The added line only steers Claude, so he should still set the subagent depth, concurrency and spend limits.